When a location drops out of a sales table, the missing row looks like faulty data, so a group with no sales for the period stays in the report showing zero. A related risk is a breakdown whose rows fail to add up to the overall figure. That mismatch is to be stated openly, since publishing the figure silently would mean presenting an indefensible number. Both requirements are checks that Claude runs before delivery under the report-builder skill in Anthropic's Small Business plugin.